**`server-side-fallback` beta on follow-up requests**

A `server-side-fallback` beta (the header value is `server-side-fallback-2026-07-01`) governs more than the `fallbacks` field. The Claude API accepts a `fallback` block, the marker of a handover from a refusing model to another, only when the request uses this beta. A later request whose messages include such a block needs the beta as well, and leaving `fallbacks` unset on that request doesn't lift the requirement.